**"Disabled by your organization" on the Auto permission mode**

While testing Auto mode checks through an LLM gateway, you may open the permission modes of a Claude Desktop Code session and find no **Auto** row, or find it marked `Disabled by your organization`. Two places need a look. One is the Claude Code managed settings on that device, which should not set `disableAutoMode`. The other is the Claude Desktop setting **Allow Auto mode**, whose key `autoModeEnabled` should not have the value `false`.